The operations manager at an electric utility has set up an email filter to catch safety messages from Anthropic. She mentions it to the developer of the utility's bill-explainer chatbot, assuming that is how she'll hear when something needs her attention.

The filter won't catch them. The utility holds its own bucket under Enterprise Frontier Safeguards (EFS) on Claude Platform, and in that arrangement Anthropic doesn't notify the customer of a Safety Case, the item that the customer answers with a response file. The utility finds out by watching its Amazon S3 or Google Cloud Storage bucket.

The developer should tell her to set up alerts for new files in that bucket. Timing matters, because a Safety Case has a 7-day response period and the chatbot's developer can't respond on the utility's behalf. If the utility needs longer, it must tell the developer before those 7 days end.